The morning after a travel-booking site moved its fare-checking agent onto its own servers, four bug reports arrived. The input spreadsheet and repository were absent, procedures kept in the repository went unnoticed, a script's token was missing, and a language runtime couldn't be found.

All four trace to one change. The team switched Claude Managed Agents (beta) from a cloud environment to a self-hosted sandbox, where its own worker program executes the agent's bash and file tool calls. These cloud features stop working after that switch:

* `file` and `github_repository` session resources
* repository skill discovery
* environment variable credentials in vaults
* the cloud sandbox's preinstalled runtimes and packages

The team now stages input files and mounts the GitHub repository itself, and the sandbox holds only what the worker provides. If the tools don't have to run on company infrastructure, a cloud environment has all four features.